Capacity planning for a contract-drafting tool has stalled on one spreadsheet cell. The team is moving long drafting jobs from the Messages API to Claude Managed Agents sessions, and someone assumed the move would free the organization's token allowance for the chat feature.

Two sets of limits apply. Managed Agents (beta) endpoints have their own request-per-minute (RPM) limits, counted per organization and separate from the Messages API token limits. For example, create operations on Agents, Sessions and Vaults are limited to 300 RPM. Model inference inside a session is a different matter: it still draws from the organization's standard ITPM and OTPM limits (input and output tokens per minute).

The spreadsheet therefore needs two rows. One tracks requests to Managed Agents endpoints against the RPM limits, and the other adds the drafting sessions' tokens to the chat feature's tokens under the standard ITPM/OTPM limits.